Subscribing too early is a known failure in Windows applications that use the Zoom Video SDK Canvas API, the interface that renders video directly to a window. Consider this call, placed in the `onUserJoin` callback:

```cpp
user->GetVideoCanvas()->subscribeWithView(hwnd, aspect, resolution);
```

At that point the joining user's video is not ready, so the call fails. The Zoom plugin's `video-rendering.md` example, in the `anthropics/knowledge-work-plugins` repository, recommends subscribing in `onUserVideoStatusChanged` instead and identifies the returned failure as Error 2, named `Internal_Error`.